**We've run our list on Mailchimp for years. Am I right that Migma for Claude can pull in what we already have there?**

That's right. The Migma email marketing plugin for Claude lets you connect Mailchimp, and also Klaviyo or HubSpot, and bring over your recent emails and your audience. According to its Claude marketplace listing, Migma learns from the emails that already work for you and creates new ones in the same style, aimed at the same people. Emails that live outside those three platforms are not shut out: HTML emails from anywhere else can be imported as well.